An accounting-software consultant has two automation jobs. One involves a web portal for submitting timesheets. The other involves an old desktop ledger program that works only with mouse and keyboard. She wants to know whether one vendor can cover both or whether she needs two.

Anthropic's Python and TypeScript SDKs offer a beta browser toolset for webpages and a beta computer toolset for desktops, and each needs a driver that operates the browser or desktop. The partner drivers divide up like this:

- Browser Use: browser toolset.
- Browserbase, with its Stagehand driver: browser toolset.
- Daytona: computer toolset.
- E2B: both the browser and the computer toolset.

For the timesheet portal she can pick Browser Use, Browserbase, or E2B. For the ledger program the choices are Daytona and E2B. Among these four, only E2B has drivers for both jobs.